**Did Mutiny's revenue move after launch?**

Anthropic's Mutiny case study reported that the company's monthly recurring revenue (MRR) had grown 120% week over week since launch. The case study tied that traction to product quality, saying it translated directly into business results. Mutiny builds AI agents on the Claude Platform that create branded sales assets such as pitch decks, and its CTO, Nikhil Mathew, credited the model: "Opus is what allowed us to connect all of those dots." The figure is a week-over-week growth rate for the period following launch.